**I trimmed a long prompt file and want to see how many Claude tokens I saved. Does the counting endpoint remember my earlier request so it can report the change?**

It keeps no memory of earlier calls. The Claude API's `count_tokens` endpoint (`POST /v1/messages/count_tokens`) is stateless, so each request is counted on its own. To measure the difference between two versions of a file, make two requests, one for the old text and one for the new text. Read `input_tokens` from each response and subtract.

Taking the new count minus the old count gives a negative number when your edit removed tokens and a positive number when it added them. Send the same model ID in both requests, such as `claude-opus-5-6`, since counts are model-specific.